**`importThirdPartyHistoryIntoOrgUUID` and memory migration**

`importThirdPartyHistoryIntoOrgUUID` is the configuration key that must be deployed on a computer for Claude Desktop to copy memory word for word from Claude (third-party), the setup on a cloud provider, into Claude Enterprise. The key isn't enough alone: Anthropic also turns memory migration on for each organization separately, and the Anthropic account team can say whether it's on. Deploying the key is the only approval the organization gives, and Claude doesn't ask users before copying.